Priyanka administers software for a market research firm whose models come through an LLM gateway. She never wrote a model list, yet analysts see a full menu of models, and new chats begin on one she didn't choose.

This is how Claude Desktop on third-party (3P) behaves when `inferenceModels`, the key that lists the picker's models, is unset. If the provider and credential kind support model discovery, Claude Desktop fills the picker from the provider's model list at launch. Unless a default model is set, the first discovered model is the default on providers other than the Claude API, Claude Platform on AWS, and Claude Models on Google Cloud (Anthropic managed).

In Claude Desktop 20.24353.0 or later, Priyanka can keep discovery and choose the default with `defaultModel`, after updating devices first:

```json
{
  "defaultModel": "claude-sonnet-5"
}
```